More than 70% weekly active users by week 4 is one sign that an initial Claude deployment can grow. Admins should also see several repeatable use cases validated and written up in every participating department, along with champions who have agreed and been briefed to lead a team workshop. Going broad typically brings a revised governance posture (the stance on how freely skills are shared), additional security-cleared connectors, and further departments with champions of their own. Meeting all three conditions marks readiness to exit the Pilot, Phase 1 of the rollout.